Dev manages a company knowledge base spread across Confluence, Box and Slack. Before letting a tool go looking for brand materials, he wants to read how it queries each platform and how it decides which documents count most.

Both answers are written down in Tribe AI's Brand Voice plugin for Claude Cowork, inside its `discover-brand` skill, the skill that orchestrates brand discovery. That skill keeps two reference files:

```
skills/discover-brand/references/
├── search-strategies.md
└── source-ranking.md
```

`search-strategies.md` contains platform-specific query patterns, so it answers Dev's question about how each platform is searched. `source-ranking.md` contains the ranking algorithm and the categories for sources, which answers his question about which documents carry weight. The plugin keeps this detail in `references/` so that the skill's `SKILL.md` stays focused.